**I logged in with the flagged-messages scope. Can I leave my API key exported?**

My shell always has `ANTHROPIC_API_KEY` set. I assumed the SDK would pick the right credential for Safety Case message reads by itself.

**Answer:** Don't leave it set. On Claude Platform, the SDK and the CLI take the `flagged_messages:read` access token from your sign-in or from your Workload Identity Federation settings, and some environment variables override that token. Before reading flagged messages through the Safety Cases API (beta, part of the Compliance API), unset `ANTHROPIC_API_KEY`, `ANTHROPIC_AUTH_TOKEN`, and any other variable with that overriding effect:

```bash
unset ANTHROPIC_API_KEY ANTHROPIC_AUTH_TOKEN
```

In Python, you then build the client with no arguments, as `anthropic.Anthropic()`.